During her evening walks, Camila brainstorms menu ideas for her food truck by chatting aloud with Claude. Afraid the ideas will vanish, she stops every few minutes to scribble Claude's suggestions in a notebook.

The notebook isn't needed. Conversations held in voice mode, Claude's beta feature for speaking and hearing replies, are saved. Claude keeps a textual transcript of each audio conversation in chat history, the same way it keeps typed conversations. Once home, Camila can open her chat history and read what was said. Because text and voice can share one conversation with context intact, she can also carry on by typing. Voice mode is available on the Free, Pro, Max, Team and Enterprise plans through Claude Mobile, Claude Desktop and the web.